# From Plain-Language Request to Cart: Inside the Shopping Agent of Anthropic's Commerce Blueprint

A shopping agent lets a consumer say what they want in ordinary words and then helps them get it. Anthropic says this pattern is already in use: enterprise customers including Shopify and Priceline have agents through which consumers search in plain language, find the item, compare it and buy it. More broadly, Anthropic states that many of the world's biggest retailers, marketplaces, e-commerce platforms and travel companies build shopping agents with Claude.

Anthropic's commerce blueprint gives other teams a working implementation of such an agent. Its shopping abilities can be read as a path toward checkout. The agent searches the catalog and gathers a suitable set of items, even when one request covers several products. It keeps the customer's preferences in memory and shapes its suggestions around them. Products, comparisons and the cart are displayed inside the conversation, so the customer sees more than a text reply. Once the items are chosen, the agent fills the cart and passes it to checkout.

The blueprint's repository provides these abilities as skills and tools in six areas:

1. catalog search
2. multi-item planning
3. deep research
4. personalization
5. customer care
6. in-conversation UI

Several of the names line up with the behavior above. Catalog search and multi-item planning correspond to locating and assembling products, personalization to the use of remembered preferences, and in-conversation UI to showing products, comparisons and the cart where the customer is chatting.